# Reply to a developer: "The model accused my file reader of impersonating the user"

You wrote that your data-cleanup agent, built on Claude Sonnet 5.5 through the Claude API, told a user that a tool's output held text pretending to come from them, and then asked the user to confirm it. The user really had typed that sentence.

Claude Sonnet 5.5 is trained to resist indirect prompt injection, which means malicious instructions carried in by tool results or other material it reads while working. Occasionally it puts a real mid-task message in that category and either ignores it or requests confirmation. Two placements can lead there: inside a `tool_result` block, and in a mid-conversation system message sitting directly after a tool result.

Your harness concatenates the typed message onto the tool's output, so it lands inside `tool_result`. Claude Sonnet 5.5 misreads that position more often than any other, and user text should never go there. Send it as a user turn: in the user message that carries the results, add a text block after the final `tool_result`.

You also mentioned a "tokens remaining" line appended at each step. The known triggers share one trait, which is text showing up right behind tool results. A harness countdown does this, as do per-step instructions or context and user messages sent partway through a multistep turn. A countdown or per-step instructions can do it on every single tool call, while an occasional one-turn reminder is much rarer and can be spaced out further if it provokes the reaction.

Because your users can type mid-turn, remove the countdown. Task budgets, currently in beta, add a similar countdown and haven't been seen to cause this misread. Should it occur with a task budget set, try the session without one.